In Claude Academy's financial modeling example, Claude produced a multi-sheet Excel model formatted to match the firm's investment committee (IC) template. It had five sheets: Executive Summary, Financial Model, Scenario Analysis, Risk Assessment, and Comps & Valuation. The Financial Model sheet held 5-year projections. The Scenario Analysis sheet held three scenarios plus a sensitivity table for internal rate of return (IRR) across 25 combinations.